**Does Anthropic only say Claude Opus 5 is safe in the launch announcement, or did they write up actual evaluations somewhere?**

A separate document exists for that purpose. It is called the system card, and the one for Claude Opus 5 is at https://www.anthropic.com/claude-opus-5-system-card. The safety evaluations for the model are reported there, along with the deployment decisions made for it.

The announcement you mention lives at a different address, https://www.anthropic.com/news/claude-opus-5, so make sure you open the system card link when evaluations are what you want. Note also that this card covers Claude Opus 5 specifically, the model released on July 24, 2026. That model is now legacy, and Claude Opus 5.6 is the current Opus model.